**Q: Who is allowed to redeem a Resumable Messages token when Claude runs through Google's own managed offering?**

Only the Google Cloud project that received it. Resumable Messages (beta, header `resumption-2026-10-08`) can return a resumption token when a turn stops early, and a later request sends that token to continue the turn. The general rule limits a token to the organization and workspace that received it. On Claude Models on Google Cloud (Google managed), the project replaces both of those, so the resuming request has to be sent from the same project as the request that produced the token. The time limit still applies as well: a resumption token expires 24 hours after the response that returned it.